Choosing between Anthropic managed and Google managed Claude Models on Google Cloud makes no difference to which models can carry on a conversation during a slow tool call. Each offers it for Claude Fable 5.2, 5.1 and 5, Claude Mythos 5.2, 5.1 and 5, Claude Opus 5.6, 5.5, 5 and 4.8, Claude Sonnet 5.6, 5.5 and 5, and Claude Haiku 5.5. Those 14 are also the models listed for the Claude API and for Microsoft Foundry (hosted on Anthropic). The capability is async tools, used through the Messages API.